# Briefing: the launch of Claude Code contribution metrics

**What was announced.** On January 29, 2026, Anthropic introduced contribution metrics in Claude Code as a public beta. The feature lets an engineering team measure how Claude Code affects its velocity by tracking two kinds of output produced with Claude's help: pull requests (PRs) shipped and code committed.

**Who could use it at launch.** The beta was made available to customers on two plans, Claude Team and Claude Enterprise.

**Anthropic's internal figures.** Anthropic said in the announcement that its own engineering teams use Claude Code extensively and that contribution data had helped it quantify the impact. It reported two numbers:

- A 67% increase in PRs merged per engineer per day, seen as internal adoption of Claude Code increased.
- A share of 70–90% of code being written with Claude Code assistance, across teams.

The two figures describe different things. The first is a change in a rate, counted per engineer and per day. The second is a proportion of code, given as a range across Anthropic's teams. Both are Anthropic's own reports about its own engineers as of January 29, 2026.

**Purpose for customers.** Anthropic presented contribution metrics as a way for other organizations to measure the same kind of impact among their own engineers. A Team or Enterprise customer using the beta looks at its own merged PRs and committed code to see what Claude Code contributed.